A tabletop-campaign companion keeps a long cached conversation of lore and session history. Now and then `claude-opus-5-5` refuses a request, and the app sends the whole conversation to a different model. The founder dislikes paying to cache all that history again and has considered trimming it before each resend.

Fallback credit addresses this cost. It is a beta Claude Platform feature for retrying a refused request on another model without paying to cache the conversation twice. The app sends the beta on the first request and on the retry:

```text
anthropic-beta: fallback-credit-2026-07-01
```

The refusal can then carry a token, which the retry passes as `fallback_credit_token` to a permitted fallback model within 5 minutes. Trimming would break the match with the refused request. Only the part that the first model read from its cache is credited.